**Every listed Bundle is clean, but the host is still blocked (Claude Tag API)**

You've read the domain entries of all Bundles the API returned and none matches the blocked host. The search was incomplete, because the Claude Tag API (beta, Claude Enterprise organizations only) doesn't list Bundles managed by Claude Tag itself. Continue in claude.ai, and contact your Anthropic account team when that also turns up nothing. This order applies when tracing the domain entry that makes a credential request fail with `credential_host_restricted`.